**Q: File format, name and delivery time for the Claude for Manufacturing maintenance export?**

The plugin's spec calls for a CSV encoded in UTF-8, comma-delimited, with a header row and quoted text fields. This is the file a plant's IT team schedules when its CMMS (maintenance system) has no live connector. The name follows this pattern, dated the day of export:

```
cmms_maintenance_<YYYY-MM-DD>.csv
```

It lands in the plant's export folder, beside the files from the MES (manufacturing execution system). The cadence is nightly, with the file arriving by 02:00 local time, or else whatever cadence the MES files use.